**Q: My parents speak Hindi and my partner speaks Portuguese. Am I right that Claude can now talk out loud in both?**

You're right. Hindi and Portuguese are both among the languages that Anthropic named in the beta update to Claude's voice mode announced on July 23, 2026. The announcement said voice mode speaks many more languages and listed French, German, Hindi, Indonesian, Italian, Japanese, Korean, Portuguese and Spanish. Those nine were introduced with the word "including," so they are examples of the wider coverage. A subscription isn't needed for any of them, because the Free plan includes every language available in voice mode.